**One search box instead of two**

A museum's IT administrator gave the curators two search boxes for the collection notes: one for questions like "paintings about harvest time" and one for catalog numbers. Curators keep choosing the wrong box.

Hybrid search removes the choice. The Claude Academy course "Building with the Claude API" describes it for RAG (retrieval-augmented generation) pipelines in three parts:

1. The user's question goes to semantic search, which finds conceptually related content.
2. In parallel, the same question goes to lexical search, which finds exact term matches; BM25 is a popular algorithm for this.
3. The results of both searches are merged.

The merged results combine both approaches for better accuracy. For the museum, each curator types into a single box, both searches run on whatever was typed, and one merged set of passages comes back.